**Which attributes hold the human-readable reason and the request identifier on an Anthropic Python SDK exception?**

Use `e.api_message` for the reason and `e.request_id` for the identifier. The first carries the `error.message` text from the Claude API's error response, and the second carries its `request_id`. Both are read directly from the exception you caught. With the latest SDK version, a spend-cap branch might show the message while a 429 branch records the ID:

```python
except anthropic.EnforcedSpendLimitReachedError as e:
    print("Monthly spend cap reached:", e.api_message)
except anthropic.RateLimitError as e:
    print("Rate limited. Request ID:", e.request_id)
```

A general `anthropic.APIStatusError` branch, which handles every other error response, can print the same two attributes.